**Q: Just checking: the examples in Anthropic's AI guide for investment firms assume a human signs off before anything goes out, right?**

That's right. Anthropic's guide "The AI Investment Firm" states this assumption for every example it outlines: a person reviews and approves the work before it goes to a client, gets filed, or is acted on. The condition applies to all of the guide's examples, so none of them should be read as Claude sending, filing or acting on work without a person's approval. The same idea appears at the highest level of the guide's AI maturity curve, "Core business processes", where Claude runs the process and a person reviews the exceptions and approves the results before they're acted on.